Everything works for a real-estate search bot on the Claude API until it sends back the listings from its first tool call. That follow-up request returns a 400 `invalid_request_error`, and the message contains this text:

```
`thinking` or `redacted_thinking` blocks in the latest assistant message cannot be modified
```

The developer first suspects the listing data, but the error points at the previous assistant message. When a request that continues a conversation after a tool call fails with this message, the application is altering the assistant's thinking blocks before sending them back.

The developer should inspect any code that touches Claude's reply between receiving it and resending it. In this bot, a helper shortens long strings to save database space. The repair is to send the entire assistant message back unchanged and then append the `tool_result`, the block that carries the tool's output.